**Quick check on accrual-schedule: it drafts the journal entries but doesn't post them, correct?**

Correct. In the Month End Closer plugin from the Claude marketplace, the accrual-schedule skill produces each journal entry (JE) as "a draft for controller approval, not a posting." The skill is used during month-end close to build the period-end accrual schedule. It takes three steps for each accrual: it computes the entry, cites the support behind it and drafts the JE. A controller therefore receives the computed entry, its cited support and the proposed journal entry to approve, and the skill itself posts nothing.